**My approval callback for the computer toolset returns the string "yes". A truthy value should count as approval, right?**

No. In the Anthropic TypeScript SDK's beta computer toolset (`computer_toolset_20260801`, used by subclassing `BetaAbstractComputerToolset20260801`), the `confirm` option is asked before each call runs, and only `true` approves it. Any other answer refuses the call, so `"yes"` blocks the action. An exception thrown from `confirm` refuses the call as well.

If you want to word the refusal yourself, throw a `ToolError`:

```ts
import {
  ToolError,
  type BetaComputerConfirmContext,
} from '@anthropic-ai/sdk/helpers/beta/toolsets';
```

Typing your callback as `(ctx: BetaComputerConfirmContext) => Promise<boolean>` helps you return a real boolean. When the tool runner handles the loop, a refused call also stops that turn's remaining computer actions, while other tools in the turn still run.